**Q: I teach in Texas. How does the Claude for Teachers differentiation skill figure out which state's standards to use?**

Before any call to the Learning Commons Knowledge Graph, the `k12-lesson-differentiation` skill tells Claude to scan the conversation and any uploaded lesson for three kinds of signals:

- statements such as "I teach in [state]"
- state-specific standard code formats (TEKS, SOL, OAS/PASS, MA, CA/HSS, CA/CCSS)
- state agency domains in the lesson's URL, such as tea.texas.gov

Saying that you teach in Texas is one such signal. When a state is found, it is passed in every call to the connector's `find_standard_statement` tool in this form:

```
jurisdiction="<state>"
```

All output then uses the state framework's codes rather than national proxies.